**Moved to `claude-sonnet-5-6` and expected the summary to track the reasoning live**

*Q: I believed a streamed thinking summary always ran alongside the model's reasoning, like commentary. On Claude Sonnet 5.6 my Python loop sits idle and only then prints the summary. Did I set `display` wrong?*

Your setting is probably fine if it reads `"display": "summarized"` inside `thinking`. The timing comes from the model. Claude Sonnet 5.6 and Claude Opus 5.6 deliver the thinking summary late, once the reasoning has finished. A loop that prints `thinking_delta` events has nothing to print until then, so the summary appears after a pause and the answer follows it.

If users need a sign of activity during that wait, use thinking titles, the feature meant for showing status in the pause.